**Showing a company name on Claude invoices**

Suppose a business takes an individual paid Claude account, pays with a method held in the owner's personal name, and wants the company name on its invoices. The fix is made in Settings > Billing while the payment method is being added or updated. The company name goes into the "Bill to" field, after the business checks the box labeled "Use a different name on invoices". As with other billing detail updates, the change affects future billing cycles only.